The Claude Academy connector is listed in the claude.com marketplace with the tagline "Search, read, and work through Claude Academy courses and tutorials." It brings Anthropic's free learning site into Claude. Once it is added, a user can ask Claude to find a course on a topic, to list what's available for a product, or to walk them through a tutorial.